Read/write call classification in Get Connector Usage (`GET /v1/organizations/analytics/connectors`, a beta Claude API endpoint for Claude Enterprise organizations with a `read:analytics` key) sorts connector tool calls into `read_call_count`, `write_call_count` and `unclassified_call_count`. It is forward-only, and each surface has its own start date: Claude in Office from 2026-05-29, Claude Code from 2026-05-30, claude.ai from 2026-06-01 and Cowork from 2026-06-02. Calls made by Cowork clients that predate annotation forwarding are counted in `unclassified_call_count`.